**Sending Claude's previous answer back unchanged**

A multi-turn app might resend a reply in which Claude fetched a web page and cited it. Neither part needs stripping on Claude API version `2026-10-21`: the fetched document sits inside the web fetch tool result, and the citations sit on text from Claude's own turn, both of which remain valid. Trouble arises only when a standalone document is attached at the top level of Claude's turn, which returns a 400 error. Such a `document` block has to move from the `assistant` message to a `user` message.